Tomasz, a backend contractor, already started an MCP server for a logistics client using Express. The client has not yet picked a hosting company and may switch later. Tomasz wonders whether he can push his existing code to Cloudflare Workers and call it done.

According to the `build-mcp-server` skill in Anthropic's mcp-server-dev plugin, he cannot treat Workers that way. The skill's Cloudflare Workers scaffold is Workers-native and runs on a different runtime, so it is not a deploy target for the Express scaffold described in the skill's `remote-http-scaffold.md`. They are two separate starting points.

The skill's advice depends on the goal. Someone who needs portability across hosts should stick with Express. Someone who just wants the server live should start with Workers. Since his client may move between hosts, Tomasz stays with Express.